A bid manager at a mid-sized construction firm in Rotterdam spends her mornings looking for contracts across Europe that her company could bid on, and her afternoons keeping track of the bids already in progress. She works with Claude and wonders whether one add-on could cover both halves of her job.

The Claude marketplace on claude.com lists a plugin called Cobrief that matches this need. Its listing describes it in one line: "Search European procurement data and manage your tender pipeline." The first part covers finding opportunities, and the second covers handling tenders, meaning the formal bids a company submits for contracts, as they move along. To get it, she opens the Cobrief page at claude.com/marketplace/plugins/cobrief and selects "Add to Claude", which opens in a new tab.